# Page structure in Claude for Manufacturing artifacts

Claude for Manufacturing, a plugin in the GitHub repository anthropics/claude-plugins-official, keeps one house style guide, `shared/artifact-style.md`, for the HTML pages (artifacts) that its skills produce. The basic unit of that layout is the panel, a bordered card that holds a block of content. A panel uses the surface colour `--paper-raised` and sits on the page background `--paper`. Its border is `1px solid var(--line)`, its corners have a 4px radius, and its padding is `1.5rem`.

Panels live inside a `.page` container, which is a flex column no wider than 900px and centred with `margin: 0 auto`. Spacing between panels comes from the container's `gap` of `1.25rem` rather than from margins on the panels.

```css
.panel {
  background: var(--paper-raised);
  border: 1px solid var(--line);
  border-radius: 4px;
  padding: 1.5rem;
}
.page {
  display: flex;
  flex-direction: column;
  gap: 1.25rem;
  max-width: 900px;
  margin: 0 auto;
  padding: 2rem 1.5rem;
}
```

At the top comes a header that every artifact shares. It gives the plant or site name, the page's job in one line, and the time of generation, and it carries no hero and no illustration. Names for areas and shifts follow the plant's own vocabulary, as recorded in the config profile that the plugin's `onboarding` skill captures.

```html
<header class="page-header">
  <div>
    <h1>Data Quality Report</h1>
    <p class="meta">Fairview Plant · Generated Sep 8, 2026 06:12</p>
  </div>
</header>
```

Tables separate their rows with hairline dividers instead of a heavy grid. Numbers and identifiers are right-aligned and set in `--font-mono`, the guide's monospace font token, and each table is wrapped in `.table-scroll`. A wide table gets its own `overflow-x: auto` wrapper, which keeps the page itself from ever scrolling sideways.